Every small change to the booking system takes months, and the product manager at a hotel group wants to know whether that could ever be different. Only a few engineers understand the old code, and each release has to be carefully coordinated.

According to Anthropic's Code Modernization Playbook, development teams freed from the constraints of legacy systems see a dramatic acceleration in feature delivery. The playbook says that multi-month projects compress to weeks. Its explanation is that modernization, the move to modern languages, frameworks and architectures, eliminates technical barriers that previously required specialized knowledge and careful orchestration.

Both of those barriers match what the product manager sees: reliance on a few experts and delicate coordination of changes. The playbook counts this faster delivery under speed and scale of development, one of the four kinds of return it attributes to code modernization.